**Steering how a dream organizes its result**

You can influence how a dream reads its sessions and arranges the memory store that it outputs by sending written guidance with the create request. Dreams are Claude API jobs, in beta, that reorganize a memory store from past session transcripts. The guidance is not required, but when present it must be at least 1 character and no more than 4,096. It travels in the `instructions` field of `POST /v1/dreams`.

```json
"instructions": "Organize the output by topic."
```